**Claude 3.5 Sonnet as judge: one critical omission fails an answer**

The Claude judge in the recorded run of the Claude Cookbook guide "Retrieval augmented generation" (July 2, 2024), Claude 3.5 Sonnet, marked an answer incorrect for leaving out a single critical item, although everything the answer did say was right. The question concerned regional availability of the Claude.ai API and iOS app. The pipeline's answer named Canada and Europe but omitted the United States, which the reference answer included. The judge called the omission significant and returned `false` in its `<is_correct>` tag.